**Q: `/call-list` requirements? And what do extra connectors get me?**

In Anthropic's Small Business plugin, the `/call-list` command needs HubSpot to start. The other connectors are additions on top of that:

- Mail, meaning Gmail or Microsoft 365, adds email context.
- Google Calendar adds the calendar blocks.
- Apollo or Clay adds company fit. This one is metered, and you are asked about it once.

None of the three additions is part of the gate, so the command can begin with HubSpot alone and simply goes without the email context, calendar blocks or company fit that the missing tools would supply.